The MCP Contributor Discord, the server for people working on the Model Context Protocol (MCP) and its projects, does not allow the marketing of products or services. Vendors can still come up in conversation, under one condition: they are mentioned only as examples relevant to the MCP specification. A mention that promotes a product falls outside that allowance.